A developer building a Zoom Cobrowse SDK integration, which lets an agent browse a web page together with a customer, may need to know which keys belong in a `.env` file and where the value for each one comes from. The zoom-cobrowse-sdk skill, shipped inside Zoom's partner-built Claude plugin in anthropics/knowledge-work-plugins, answers that question by pointing to one of its own files. The standardized key names, along with where to find their values, are documented in `references/environment-variables.md`.